**Delegating to Agents: a Claude marketplace plugin**

Delegating to Agents is a plugin in the Claude marketplace for passing a bounded piece of work, meaning a task with defined limits, to a second AI agent. The receiving agent is one that runs as a CLI (command-line interface) or a TUI (terminal user interface). Five such agents are named in the plugin's listing: Codex, Cursor, Pi, Claude Code and Hermes.

*Contents.* The plugin contains a single item, a skill called `delegating-to-agents`. Its name is the plugin's title written in lowercase with hyphens. According to the listing, a handoff made with the skill has four parts:

1. **A complete brief.** The other agent receives a full description of the job.
2. **An isolated workspace.** The delegated work takes place in a separate space.
3. **Watchable progress.** The person using the skill can watch progress updates.
4. **Reported results.** The outcome is reported back up the chain.

Taken together, these parts cover the start of the task (brief and workspace), its middle (progress updates) and its end (results).

*Provenance.* Delegating to Agents is an adaptation. Its listing credits Lex from SigmaStudioz with adapting it from `davidondrej/skills`, and it marks that origin with "MIT". The credit line reads in full: "Adapted by Lex from SigmaStudioz from davidondrej/skills (MIT)."